**My team ran a bunch of Claude Code sessions twenty minutes ago and I don't see them on the Breakdown tab. Is it broken?**

A delay is expected there. The figures on the Analytics **Breakdown** tab (beta) in the Claude government organization admin portal run one to two hours behind, which is one way the tab differs from **Overview**. Activity from twenty minutes ago is too recent to show up, so check again after a couple of hours. While you're there, confirm that **First day** and **Last day** include the right date. **Breakdown** uses UTC days and **Overview** shows times in your browser's time zone, so the UTC date of those sessions may not be the same as your local date.